**Q: Which rate limits apply to a Zoom Video SDK account?**

That depends on the Video SDK plan. The rate-limits reference in the Zoom plugin (Anthropic's knowledge-work-plugins repository) maps each plan to one of Zoom's rate-limit tiers, Pro or Business+:

| Plan | Uses limits |
|---|---|
| Pay As You Go (Deprecated) | Pro |
| Annual Prepay Monthly Usage | Pro |
| All other plans | Business+ |

Only two plans get Pro limits: Pay As You Go, which is marked as deprecated, and Annual Prepay Monthly Usage. A Video SDK account on any other plan uses the Business+ limits.